Renée, a game developer, tries to install a plugin in Claude Code that looks harmless, and the install is refused:

```text
Plugin "<name>" is blocked by your organization's policy and cannot be installed
```

An attempt to enable a blocked plugin gives the same line ending in `cannot be enabled`. The cause lies in managed settings, which an administrator controls, and the plugin itself isn't always the target. The block can be on the plugin, on its marketplace (the catalog it comes from), or on a dependency it needs.

Some install or update messages state the reason:

```text
Plugin "<name>" is from marketplace "<marketplace>", which is blocked by your organization's policy
Plugin "<name>" depends on "<dep>", which is blocked by your organization's policy
```

Renée asks her administrator which entry applies.